Whether to accept lower-confidence material is a lawyer's decision, so thin results from the configured legal research tool are not to be padded with web search or model knowledge without asking. Claude instead reports what turned up, stops, and lets the user choose among a broader query, another research tool, a web search whose results carry `[web search — verify]` and should be checked against a primary source, or flagging the point as unverified and stopping. In the `/oss-review` skill of Anthropic's claude-for-legal ip-legal plugin, this rule is called "No silent supplement."